The operations lead at a small tea company wants to see what information Claude can look up about the shop's chats, customers and sales once MyChatBot is connected. She asks for the tool names so she can note them for her team.

The MyChatBot connector for Claude includes these get tools: `get_chat`, `get_chat_messages`, `get_client`, `get_follow_up`, `get_integration`, `get_order_stats` and `get_usage_summary`. Its list tools are `list_assistants`, `list_channels`, `list_chats` and `list_clients`.

In daily use she types requests in plain English in a Claude chat. MyChatBot's listing describes asking how the shop did this week to get orders, revenue and channels, reading any customer conversation, and seeing the newest leads.